A municipal transit agency's chatbot answers riders' questions about bus schedules. Its developer switched it to Claude Fable 5.2 (`claude-fable-5-2`) and then went looking for an off switch for the model's reasoning, since "when is the next 14 bus?" hardly needs deliberation.

No such switch exists. Claude Fable 5.2 has exactly one thinking mode, adaptive thinking, in which the model itself decides how much to think. That mode is always on and can't be disabled. The manual `budget_tokens` style of extended thinking belongs to earlier models.

What the developer can steer is depth, through the effort parameter. On the Claude API, Claude Fable 5.2 defaults to an effort of `high`. For schedule lookups, the fix is to stop hunting for a disable flag and set effort explicitly to a level that suits simple questions.